A product manager at a consulting firm has colleagues in finance, lab research and sales, and she needs to explain which of their jobs would suit a model that can run Python for them.

Anthropic listed five key use cases for the code execution tool when it announced the beta feature on the Anthropic API on May 22, 2025:

- Financial modeling: projections, investment portfolio analysis and complex financial metrics.
- Scientific computing: simulations, experimental data and research datasets.
- Business intelligence: automated reports, sales data analysis and performance dashboards.
- Document processing: extracting and transforming data across formats, formatted reports and automated document workflows.
- Statistical analysis: regression analysis, hypothesis testing and predictive modeling.

Her finance colleagues fit the first category, the lab researchers the second, and the sales team the third.